**Worked example: ending a member's spend override in Claude Enterprise**

An administrator of a Claude Enterprise organization has a member with a per-user override, a spend limit that applies to that one person. The project that called for it has finished, and the administrator wants the member back on whatever limit they inherit. The Claude API's beta Delete Spend Limit endpoint handles this case.

With the override's ID stored in `SPEND_LIMIT_ID`, the administrator runs the command below, which passes the API key in the `Authorization` header as a Bearer token:

```bash
curl https://api.anthropic.com/v1/organizations/spend_limits/$SPEND_LIMIT_ID \
    -X DELETE \
    -H 'anthropic-version: 2026-10-21' \
    -H "Authorization: Bearer $ANTHROPIC_API_KEY"
```

When the delete succeeds, the response names the removed limit twice, in `spend_limit_id` and in `id`. The two values are always identical, but `id` is deprecated, so the administrator notes the value from `spend_limit_id`. The member now falls back to any inherited spend limit at that period.

A colleague then asks whether the same command could clear the limit on the member's group. It cannot. For an Enterprise organization, the group rows, the seat-tier rows and the organization-level rows are not deletable through this endpoint, which leaves per-user overrides as its only target.

Had the request failed with HTTP status 403, the administrator would have looked in the response body for the error code. One code that this endpoint can return with that status is `sandbox_egress_restricted`.